At a dental supply distributor, the office manager, Dana, has set up QuickBooks so that the sales assistant sees only part of the books. Now the assistant wants to use Claude with the company's tools, and Dana wonders whether she has to rebuild those limits somewhere else.

With the Claude Small Business plugin (Pro, Max, Ultra, Team or Enterprise plan), the permissions already set in each connected tool still hold. Claude reads only what the user's own account in that tool can read, and it can't see data that the user doesn't already have access to. If the assistant can't see something in QuickBooks today, the assistant can't see it through Claude either.

This holds beyond accounting. In the CRM, email, files and other connected tools, the user's account in each one sets what the plugin's skills can read.